A security analyst at a regional logistics firm spends her Monday mornings scrolling through scanner results in Rapid7 InsightVM. She already knows how to write database queries, and she wishes she could pull the findings out and question them directly, in the language she uses for every other dataset at work.

Rapid7 Bulk Export matches that wish. It is a plugin listed in the Claude marketplace, and its one-line description reads: "Export and analyze Rapid7 InsightVM vulnerability data via SQL queries". The plugin covers both halves of her problem, since it gets the vulnerability data out of InsightVM and then lets that data be analyzed with SQL, the query language for databases.

To get it, she opens the listing at https://claude.com/marketplace/plugins/rapid7-bulk-export and selects "Add to Claude", which opens in a new tab.